**Q: I've handled termination for push and webhook subscribers. What about clients on `events/poll`, which never subscribed in the first place? How do they learn that a type is gone or its schema changed?**

Poll delivery in the MCP Events extension (SEP-3415, Final, created 2026-10-05) holds no server-side subscription, so there is nothing to terminate. Removal takes care of itself: a poll against a removed event name returns `NotFound`.

For an incompatible in-place schema change, you have an option. Your server MAY mint cursors (the opaque position markers that clients send back) that encode a schema epoch, and answer a stale one with `Unsupported` and `data: {"feature": "payloadSchema" | "inputSchema", "reason": "schema_changed"}`. That forces rediscovery. If you skip this, poll clients pick up the change on their next `events/list`.